**Q: I'm new to Claude Managed Agents. After I send my question, how can my Python code see what the agent is doing and know when it has finished?**

Iterate over the session's event stream and branch on each event's `type`. The Anthropic Python SDK exposes the stream in its beta namespace:

```python
for ev in client.beta.sessions.events.stream(session_id):
    if ev.type == "agent.message":
        for b in ev.content:
            if b.type == "text":
                print(b.text)
    elif ev.type == "agent.tool_use":
        print("Running analysis...")
    elif ev.type == "session.status_idle":
        break
    elif ev.type == "session.status_terminated":
        print("Session terminated unexpectedly")
        break
```

An `agent.message` event carries text blocks in `content`, and `agent.tool_use` shows the agent running commands. The Claude Cookbook's Slack data analyst bot treats `session.status_idle` as the end of the turn and `session.status_terminated` as an unexpected termination.